An on-demand compaction request in the Claude API (beta header `compact-2026-09-04`) sends the conversation as it stands, and Claude returns a summary block that replaces those messages. The conversation in that request must still fit the model's context window. Because the application chooses when to send the request, it is also responsible for sending it early enough, before the history has grown past what the window can hold.